Contact Manager for GoHighLevel, a Claude marketplace plugin from MakeBox AI, is meant to keep GoHighLevel contacts clean and easy to use from the chat. Its listing names the main jobs: finding people and segments, seeing one full contact card, spotting duplicates and empty fields, adding new contacts, and changing tags or fields for many people.